The session ID map in the Claude Cookbook recipe "Hosting your agent" is a small lookup kept by `hosting/server.py`, the FastAPI server for a Python Claude Agent SDK agent. It links the `session_id` that a caller puts in `POST /sessions/{session_id}/messages` to the internal session ID used by the SDK. The map is necessary because the Claude Agent SDK generates session IDs itself and gives developers no way to choose them.